# Walkthrough: previewing Claude Code settings before calling `query()` in TypeScript

A build tool uses the TypeScript Agent SDK and wants to print the configuration an agent would see in a given repository. The alpha function `resolveSettings()` suits this, since it runs the CLI's merge engine for a directory without launching the Claude CLI. Its API may change before stabilization, and its output can differ from what a live `query()` session applies.

It takes one options object, and none of the fields are required. The shortest call is:

```typescript
import { resolveSettings } from "@anthropic-ai/claude-agent-sdk";

const here = await resolveSettings();
```

With no options, project and local settings are resolved relative to `process.cwd()` and all sources are loaded. To inspect another repository, set `cwd`:

```typescript
const repo = await resolveSettings({ cwd: "/path/to/project" });
console.log(repo.effective);
```

`settingSources`, a `SettingSource[]`, narrows which filesystem sources load. An empty array skips user, project and local settings:

```typescript
const withoutFiles = await resolveSettings({
  cwd: "/path/to/project",
  settingSources: []
});
```

The empty array has no effect on endpoint-managed policy, which loads independently of this option.

None of these calls include server-managed settings, because `resolveSettings()` never fetches them and `serverManagedSettings` defaults to `undefined`. If the tool holds the payload from `/api/claude_code/settings`, it passes that in:

```typescript
const full = await resolveSettings({
  cwd: "/path/to/project",
  serverManagedSettings: payload // the payload from /api/claude_code/settings
});
```

Non-restrictive keys in `payload` go through without filtering.